A report from Claude Code that the marketplace is not found, seen while trying to install the Claude Security plugin, is resolved by adding Anthropic's official marketplace before trying again:

```
/plugin marketplace add anthropics/claude-plugins-official
```

With the marketplace in place, the plugin named `claude-security` can be installed from it. Reloading plugins within that same session completes the setup:

```
/plugin install claude-security@claude-plugins-official
/reload-plugins
```